**I assume the workshop agent fills in a prepared postmortem template. Where is it kept?**

There isn't one. The postmortem-report skill in Anthropic's "Ship Your First Managed Agent" workshop (anthropics/cwc-workshops) says plainly, "There is no template." The agent builds the PDF itself, inside its sandbox, which is the environment where it runs code. Instead of a fixed layout, the skill gives the design two readers to satisfy. A director should be able to understand the event in one minute, and an engineer should be able to check every claim. The skill lists what content must appear and sets a few layout rules, such as staying inside the margins, but the design is otherwise left to the agent.